While formatting a worksheet, a teaching assistant notices that the organizer printed on the first task is missing from the third. She starts typing a friendly note so students know it was left off on purpose.

The ELA rules of Anthropic's `k12-lesson-differentiation` skill say to leave the note out. Rule R6, "Invisible modifications," directs that scaffold removals are not announced to students. A scaffold is a support such as an organizer or sentence frame. If one appears in Task 1 but not in Task 3, its absence is silent, with no label, aside or comment. The rule quotes two examples of what not to print: "(No organizer this time)" and "Try it without the frame."

The scaffold simply does not appear, so that students encounter the task on its own terms. The omission is deliberate, since the skill's rule R7 fades below-level embedded scaffolds to zero by Task 3.